**Starting video and audio after the join call**

Turning on media is the last job in the Zoom plugin's Swift example of joining a Zoom Video SDK session on macOS, and it comes after the call that joins the session. Video goes ahead of audio, with a separate SDK helper for each:

```swift
try videoSDK.joinSession(
  sessionName: sessionName,
  userName: userName,
  token: token
)

try videoSDK.videoHelper.startVideo()
try videoSDK.audioHelper.startAudio()
```

The two calls responsible are `startVideo()` on `videoHelper` and then `startAudio()` on `audioHelper`.